**Troubleshooting: `programs.efs` still has a value after the mark was removed**

**Symptom.** Your platform is ending Enterprise Frontier Safeguards (EFS) for a customer on the Claude API. You retrieve the customer's user profile, and `programs.efs` (`Programs.Efs` in the C# and Go SDKs) isn't empty.

**Expected behavior.** After the eligibility mark comes off, the field usually turns `null` in a matter of seconds. The Python and Rust SDKs represent this as `None`, Ruby as `nil`, and Java as `Optional.empty()`.

**Check that the mark was removed, and that it should have been.** There are two ways to remove it from a profile that you keep: switch off **EFS eligible** on the user profile in the Claude Console, or call the API with the same request that removes the mark for zero data retention (ZDR). Either one follows the move of the customer's traffic off EFS. A customer whom you will serve with ZDR is the exception. EFS and ZDR share the mark, so for that customer it stays on and only the traffic moves.

**Check for the customer's own approval.** Anthropic may have approved an EFS application from the customer themselves, in addition to your mark. Removing your mark doesn't end that approval, so `programs.efs` can hold on to its value, or lose it and regain it. For this customer, EFS through your platform ends when you move their traffic.

**Check the clock.** If 10 minutes have passed and the field still has a value, some features might remain in effect, and the next step is to contact your Anthropic account team.